Trying a prompt against `global.anthropic.claude-opus-5-6` on Amazon Bedrock (`bedrock-runtime`) requires no application code. The `global.` part of that ID picks the global endpoint, where Bedrock routes to regions with available capacity. Place the region setting, `ANTHROPIC_BEDROCK_REGION=us-west-2`, in front of the command, then pass the model, a token limit and the message to the `ant` CLI:

```bash
ANTHROPIC_BEDROCK_REGION=us-west-2 ant messages create \
  --model global.anthropic.claude-opus-5-6 \
  --max-tokens 1024 \
  --message '{role: user, content: "Write a haiku about rain"}'
```

Before substituting another model ID, check whether that model needs an earlier API version on Bedrock.